**Where can I find deeper guidance on avoiding generic AI-looking frontends than a one-paragraph prompt?**

Look at the frontend-design skill in the anthropics/claude-code repository on GitHub. Its path is:

```text
plugins/frontend-design/skills/frontend-design/SKILL.md
```

The skill gives a fuller treatment of the subject than the short `<frontend_aesthetics>` snippet. That snippet is a system-prompt directive that forbids overused fonts, cliched color schemes, predictable layouts, and cookie-cutter design, and asks for unique fonts, cohesive themes, and animations.

Having the longer resource available doesn't make the snippet obsolete. On Claude Sonnet 5 it works well next to the two reliable ways of getting design variety: writing out a concrete alternative spec, and asking the model to propose visual directions before it builds.